Kwame starts each task by copying a Jira ticket into Claude Code, then pastes in database query results whenever Claude needs real data. The copying takes time, and the pasted text goes stale.

MCP, the Model Context Protocol, addresses this. It is an open standard for plugging external systems into Claude as tools, meaning capabilities Claude can invoke. GitHub, Jira, databases and internal APIs are examples of such systems. If Kwame's team has MCP servers configured, Claude can query those systems and act on them directly, with no pasting in between.

Inside Claude Code, the `/mcp` command manages MCP server connections and authentication, so that is where Kwame goes to handle the connection to his team's servers. Direct access depends on those servers being configured.